**Existing caps and new connections during a Linked billing change review**

A linked customer with a $200 USD monthly spend cap, or with none, keeps that setting when the developer sends a change to a live Linked billing app for review. New connections are what get restricted until Anthropic gives approval. The Claude Console brings back the editable **Test users** list, holding the same people as before, and only they can link. In the Claude Platform OAuth beta this shows as **Who can link** reading **Test users only**.